Hours went into rechecking query strings at a 3D-printing shop, where a session viewer gets a 400 on one page while neighboring requests succeed. The developer assumed that status always points to a typo.

With Claude Platform's Compliance API, it usually does signal a request-side cause: the server rejected a parameter or header, or the API is not enabled for the organization. One 400 breaks that pattern. The "transcript page too large" error can appear when every parameter is valid. It comes from the local session messages endpoint, for a page of a very large session. Local sessions run on users' machines, whereas remote sessions run in the cloud.

To recognize it, read `error.details.error_code`; the value is `transcript_page_read_limit_exceeded`, and the message says that a page of the session's transcript is too large to read. In that case, do not resend the same request.